A marketing agency's assistant is gaining packaged know-how for house-style reports and links to the agency's tool servers. The developer is documenting which additions keep data at Anthropic.

Three Claude Platform features in this area are eligible for neither zero data retention (ZDR, Legacy or Enterprise Frontier Safeguards) nor HIPAA readiness:

- **Agent Skills**, at `/v1/skills` or `/v1/messages` with `skills`. Skill data is retained according to Anthropic's standard policy.
- **MCP connector**, at `/v1/messages` with `mcp_servers`. Its data also follows the standard policy.
- **MCP tunnels**, at `/v1/tunnels`, a research preview.

Although `skills` and `mcp_servers` go to `/v1/messages`, where standard calls are eligible for both arrangements, these features carry their own "No". Under ZDR the API should not be relied on to block them. Data they handle falls outside the arrangement and follows the feature's documented retention policy, which is what her notes should record.